A support escalation specialist forwards a customer's failed order to engineering and wonders whether software could trace the fault without changing live code on its own. T-Mobile's answer is MIRA, its AI-powered system for investigating customer issues, described in Anthropic's December 17, 2026 article. MIRA's agents, powered by Claude, search T-Mobile's systems and code for the root cause, find the error, and write a proposed fix. They send that fix to the developer who owns the code, and an engineer reviews and approves it before it ships. Previously, an investigation could mean manually searching logs and tracing a customer's transaction across multiple systems, which could take hours or even days for especially complex problems. MIRA performs the search and drafts the fix, while approval stays with a person.